**The first tap of `Space` in tap mode**

The first tap in tap mode, Claude Code's tap-to-start, tap-to-send style of voice dictation, starts a recording when the prompt input is empty. Because of that condition, `Space`, the default dictation key, still types ordinary spaces while a message is being composed. One related case involves a non-empty prompt: a recording that stopped by itself can be resumed by tapping `Space` with the cursor at the end of its unedited words.